**Making a pull request satisfy both organization and repository rules**

Some organization-wide approval requirements should add to a repository's own policy, with neither side replacing the other. In Claude Approvals, which decides who has to approve a GitHub pull request, the default lets a repository rule with a `verdict` take the place of the organization's rule. To require both instead, mark the rule in the organization policy (the policy file in the config repository) with `nested: inherit`. A pull request then has to meet that organization rule as well as the repository's rules.